Marta runs the network at a freight company. Developers on Windows laptops report that Claude Desktop times out when it connects to a new build server, and the error blames the network or the host. The server is healthy, and Claude Desktop itself is on the firewall's allow list.

The blocked program is probably `ssh.exe`. Claude Desktop reaches the host of an SSH remote session through an OpenSSH client or its own built-in client, and version 4.16336.0 or later uses OpenSSH for new hosts on Windows by default. If `ssh.exe` starts but can't reach the network, its connections fail or time out. The built-in client doesn't take over, and the error doesn't point to `ssh.exe`.

Marta's fix is to allow `ssh.exe` outbound in firewalls and endpoint security wherever Claude Desktop is allowed.